**How many seats should I buy for Claude Desktop on Amazon Bedrock, Google Cloud, or Microsoft Foundry? I'm budgeting by headcount.**

You don't buy any. Claude Desktop on 3P, the name for Claude Desktop running on a third-party provider, has no seat licenses. Your cloud provider bills your organization, and you pay for the tokens you use. If you're planning a move from Claude Enterprise to Claude Desktop on 3P, base the budget on token usage at the cloud provider that runs your inference, not on a count of users.